**Field-by-field reference: the Linked billing refresh request and response**

A customer's access token in Linked billing (Claude Platform OAuth, beta) expires within 1 hour, so the back end trades the customer's refresh token for a fresh pair beforehand. Anthropic's SDKs have no method for `auth.claude.com`. In Python, use `httpx2`, which comes with the Anthropic SDK:

```python
import os
from pathlib import Path

import httpx2

assertion = Path(os.environ["CLIENT_ASSERTION_FILE"]).read_text().strip()

response = httpx2.post(
    "https://auth.claude.com/v1/oauth/token",
    json={
        "grant_type": "refresh_token",
        "refresh_token": refresh_token,
        "client_id": "clid_01ABcDeFgHiJkLmNoPqRsTuV",
        "client_assertion_type": "urn:ietf:params:oauth:client-assertion-type:jwt-bearer",
        "client_assertion": assertion,
    },
    timeout=10,
)
```

| Field | Direction | Meaning |
|---|---|---|
| `refresh_token` | request | The customer's current refresh token |
| `client_id` | request | Your app's ID, one part of its client authentication |
| `client_assertion` | request | A JWT from your identity provider for the app's Expected audience |
| `access_token` | response | The new access token; the earlier one stops working within a few minutes |
| `refresh_token` | response | The replacement for the refresh token you sent |
| `expires_in` | response | Access token lifetime, in seconds |
| `refresh_token_expires_in` | response | Refresh token lifetime, in seconds |

The assertion above is read from the file that `CLIENT_ASSERTION_FILE` names; Anthropic's samples can also take it from the `CLIENT_ASSERTION` shell variable.

Refreshing does not buy more time overall. The refresh token's limit is 1 year from the code exchange that linked the customer, so link the customer again before then.

This snippet handles no failures. Add that handling before resending anything: certain retries end the customer's connection, and certain failures call for pausing all customers' refreshes.